# Worked example: one token's life in a Claude connector

Suppose a user connects a remote MCP server to Claude through OAuth, and Claude registered itself with the authorization server through Dynamic Client Registration (DCR). The same token endpoint serves every step below, because it handles Claude's initial code exchange and each later refresh.

**Code exchange.** After sign-in, Claude exchanges the authorization code for tokens. It waits up to 10 seconds for the answer, the same limit that applies to discovery and registration endpoints. Assume the access token's stored expiry is 14:00.

**Proactive refresh.** Claude refreshes up to five minutes before the stored expiry, so this refresh can arrive as early as 13:55. Refresh token requests get up to 30 seconds. If nothing comes back in that time, Claude counts the flow as a failure, even when the server completes the request later.

**Rotation.** DCR registers Claude as a public client, and a Client ID Metadata Document (CIMD) normally does too. The MCP authorization spec adopts OAuth 2.1's requirement that refresh tokens for public clients be rotated or sender-constrained. This server rotates, so the response that invalidates the old refresh token must also carry the new one.

**Reactive refresh.** Expiry isn't the only trigger. If Claude receives a `401` response, it refreshes in reaction to that as well.

**An invalid refresh token.** Later, Claude presents a refresh token that is no longer valid. The endpoint should answer with `invalid_grant`, the RFC 6749-compliant error code, rather than `invalid_request` or a code of its own invention.